Adding keyboard support broke startup for an auction house's TypeScript agent: the constructor now raises a configuration error. The staff also want a person to approve what Claude does in the lot-cataloguing program.

One option answers both. In the computer toolset (beta in the Python and TypeScript SDKs), a driver that implements `type`, `key` or `hold_key` needs a `confirm` callback, unless `configs` turns those tools off. The callback finds the tool's name in `ctx.member`:

```typescript
const desktop = new MyDesktop(display, {
  confirm: (ctx) => askUser(`Allow the "${ctx.member}" tool?`)
});
```

`MyDesktop` is the subclass of `BetaAbstractComputerToolset20260801`, `display` wraps the desktop, and `askUser()` is the developer's function for asking a person. Written this way, it asks before every call the driver runs. The SDK itself asks no one and runs whatever `confirm` approves. Before using anything but a throwaway machine, read the toolset's safety steps, which begin with isolating the desktop in a minimal-privilege container or VM.